tres-report-analyzer, a skill in the TRES Finance plugin for Claude Code, treats Ledger Reconciliation, Asset Roll Forward and Cost Basis Roll Forward as reconciliation reports. For these it asks four questions: how many entries in the check columns pass versus fail, which assets or wallets have the largest discrepancies, what the total slippage or gap amount is, and whether patterns appear, such as the same wallet, the same asset or the same platform recurring.